On a freshly imaged laptop, a developer wants to run a museum gift shop's product-blurb script as herself. She isn't sure which project her tools point to or whether her account may call Claude.

Local development with Claude Models on Google Cloud (Anthropic managed), the Claude API reached through a Google Cloud project, requires the gcloud CLI. Once it's installed, this command prints the project gcloud is using:

```bash
gcloud config get-value project
```

The identity that makes calls needs `roles/claude.user` on the project. She can grant it to her own account if she has permission to change the project's IAM policy:

```bash
gcloud projects add-iam-policy-binding my-project-id \
  --member="user:you@example.com" \
  --role="roles/claude.user"
```

She swaps `my-project-id` for her project ID and `you@example.com` for her Google account's email address. Her account also needs Application Default Credentials before the script can make calls.